**Quick one: where in a Claude API response do I find the list of tools that tool search matched?**

Look in the `tool_search_tool_result` block. Its `tool_use_id` ties it to the search call, and its `content` is a nested `tool_search_tool_search_result` object whose `tool_references` array lists the discovered tools:

```json
{
  "type": "tool_search_tool_result",
  "tool_use_id": "srvtoolu_01ABC123",
  "content": {
    "type": "tool_search_tool_search_result",
    "tool_references": [{ "type": "tool_reference", "tool_name": "get_weather" }]
  }
}
```

An empty array means the search matched nothing, which is not an error. Read the block for logging if you like, but keep it in the message history as is when you send the next request. This is the format of Anthropic's built-in server-side search, available on Claude 4.5 and later models.